Enterprise Admin API keys authorize calls to the Plugins API, and a Claude Enterprise organization's primary owner creates them. Each key is scoped. `GET` endpoints accept `read:plugins`, while `POST` and `DELETE` endpoints accept `write:plugins`, and some endpoints accept other scopes as well. The API is not available to Claude Platform (Claude Console) organizations or to organizations with HIPAA readiness enabled.